A security reviewer at a logistics company is asked to sign off on an unattended agent that reads error reports every morning. Her worry is that anyone who can trigger an error can plant instructions in its title.

The production notes of the Sentry triage Managed Agents quickstart (`managed-agents/sentry` in the GitHub repository `anthropics/claude-quickstarts`) advise keeping the Sentry OAuth grant read-only. The grant is the set of permissions a user approves on Sentry's consent screen. With a read-only grant, a prompt injection in an issue title can at worst read what the on-call engineer could. If **Triage Issues** were approved, the same injection could resolve or reassign issues.

In practice, the person completing the browser consent approves only **Inspect Issues & Events** and **Seer**, Sentry's root-cause analysis feature, and leaves **Triage Issues** unapproved.